After installing his platform's `ripgrep` package and setting `USE_BUILTIN_RIPGREP` to `0`, Jun, a graduate student writing simulation code, wants proof that Claude Code picked up the change. So far he has been retrying `@` mentions and guessing from the results.

A direct check exists. From his terminal's shell, he runs:

```bash
claude doctor
```

He then reads the Search line of the output. If the switch took effect, that line shows the path of his system `ripgrep`. If it reads `OK (bundled)`, Claude Code is still using the `ripgrep` binary it ships with, and Jun should look again at the variable, which belongs either in his shell environment or in the `env` block of `settings.json`.